**Q: Another tool in my plugin repo already owns `evals/`. Do I have to move its files before using `claude plugin eval`?**

No, your Claude Code plugin can keep its eval suite in a different directory. To make every run and every collaborator use it, add this to `plugin.json`:

```json
"experimental": { "evals": "quality/evals" }
```

To set it for a single run, pass `--eval-dir` on the command line, to both `claude plugin eval` and `claude plugin eval init`:

```bash
claude plugin eval init --eval-dir quality/evals
claude plugin eval . --eval-dir quality/evals
```

If both are set, the flag's directory is used. Cases, results, and `init` output all move to the chosen directory. The value must be a relative path of plain directory names, so absolute paths and paths containing `..` aren't accepted.